**Q: I've built a few agents before, but always ad hoc. Does Anthropic offer any mental model for deciding which capabilities an agent should have?**

Yes. In its September 29, 2025 article on the Claude Agent SDK, Anthropic points to the feedback loop that Claude often follows in Claude Code:

gather context -> take action -> verify work -> repeat

Anthropic presents this loop as a useful way to think about other agents as well, and about the capabilities they should be given: ways to collect information, ways to act, and ways to check the result before going around again. The article illustrates the loop by walking through how one might build an email agent with the Claude Agent SDK.